Even skeptical product managers could not tell if a human or the agent had done the work, Zain Lakhani said of his company's evaluations. In those evaluations, real product managers give a yes or no to results line by line, in place of synthetic benchmarks. Lakhani argued that this is much harder to pass than a benchmark score, since the reviewers are the people who would reject the output in production. Against that standard, the Claude-powered agent at Pendo, where he is Chief AI Officer, had a reported success rate of 90%+.